A developer building a travel itinerary planner has two kinds of input for her agent. Travelers type requests such as "add a day in Porto," and her backend sometimes has background information of its own to add. So far she has been pasting both into the same traveler message.

Claude Managed Agents (beta) accepts two kinds of sent events that match this split. The `user.*` events start a session and steer it as it progresses, so traveler requests belong there. The `system.message` events append system-level context, which suits the backend's information. A traveler request in the Python SDK looks like this:

```python
client.beta.sessions.events.send(
    session.id,
    events=[
        {
            "type": "user.message",
            "content": [{"type": "text", "text": "Add a day in Porto"}],
        },
    ],
)
```

A `user.message` event either starts the agent's work or continues it.